Drawing the architecture for a nursing-home incident reporter, an engineer marks every box "covered by Anthropic's agreement." The diagram runs Claude through Google Cloud in the Google managed form and pushes results to an outside ticketing service.

Neither box earns that label. HIPAA readiness, Anthropic's arrangement for protected health information (PHI) under a Business Associate Agreement (BAA), excludes the partner-operated platforms: Claude Models on Google Cloud (Google managed) and Amazon Bedrock. The cloud provider is the data processor there, so its compliance documentation applies. Third-party integrations are excluded too, meaning data processed by external tools or services connected to the application, such as the ticketing service.

For Anthropic's coverage of the model call, the engineer can use eligible features on the Claude API, Claude Platform on AWS, or Claude Models on Google Cloud (Anthropic managed). The ticketing service needs its own review.